**How do I check on a running MCP task?**

*I've started a long tool call as a task. What do I send to see how it's doing, and what comes back?*

Send `tasks/get` with the `taskId` string. In SEP-1686 (Model Context Protocol Tasks proposal, created 2025-10-20), that request retrieves the task's current state, and the response has this TypeScript shape:

```typescript
{
  taskId: string;
  status: TaskStatus;
  keepAlive: number | null;
  pollFrequency?: number;
  error?: string;
}
```

`status` is the current task state. `keepAlive` is the actual retention time in milliseconds, with `null` meaning unlimited. The optional `pollFrequency` suggests a polling interval in milliseconds, which you SHOULD respect when it is given. The optional `error` holds a message if the status is `failed`. SEP-1686 is the historical record of the experimental feature in the `2025-11-25` specification.